Greta planted a trap in the mock data for her property-maintenance agent in the anthropics/agent-sdk-workshop repository: a ticket about a damp ceiling looks minor, but an older note mentions a pipe repair directly above it. Workshop participants keep missing that the trap exists.

The last heading of the repository's agent README template, "The edge case to watch", is meant for this. There the author describes the scenario where the obvious move is wrong and answers three questions: what a lazy agent does, what a well-prompted agent does, and where the signal is hidden in the data.

Greta writes that the obvious move is to schedule a painter. A lazy agent does exactly that, while a well-prompted agent checks the building's history and sends a plumber. She adds that the signal sits in the older repair note, so participants know what to check in the agent's output.